**Q: My plan for the Claude Enterprise MCP tunnel is to deploy first, test a tool call, and verify the release once things work. Any problem with that order?**

Swap the order. A release of the Claude Enterprise MCP tunnel stack should be verified before it is deployed, so verification belongs at the top of your plan, ahead of the deployment and the tool call test.

Your deployment method doesn't change this step. It is identical whether you use Helm on Kubernetes or Docker Compose on a Linux host, so you can fix it in the plan even if you haven't chosen between them yet. What does differ is how you identify the release afterward: `helm list -n mcp-tunnel` for an install made with `helm`, and the image digests in the deployment directory's `.env` file for Docker Compose.